**What's the clean way to retire a custom async tool when a user runs out of export quota mid-chat? Claude Messages API.**

Withdraw it with a `tool_removal` block and leave its definition in place. That block belongs to mid-conversation tool changes, a beta feature, and it is how you stop Claude from calling a custom tool. Exports already under way aren't stranded: an async call still accepts late results, meaning results delivered afterward, once its tool has been withdrawn.

Not every model has mid-conversation tool changes. On a model without them, answer each further call to the export tool with a `failed` result that says the tool is no longer available.